**Managing stored files through the Claude API**

An application that keeps files with the Claude API may need to add one, see which ones exist, fetch content, read metadata or remove a file. Each of those five jobs has its own request. Adding a file is POST `/v1/files` (Upload File), and seeing the files is GET `/v1/files` (List Files). Fetching content uses GET `/v1/files/{file_id}/content` (Download File), metadata comes from GET `/v1/files/{file_id}` (Get File Metadata), and removal is DELETE `/v1/files/{file_id}` (Delete File). Together these five make up the Claude API's Files endpoints.